"Roughly how quick is this model?" asks the product lead of a library catalog assistant. The developer has a spreadsheet of Claude API timings, with columns for input tokens per second and output tokens per second, and the lead wants none of that detail.

The measurement that answers the question is baseline latency. It is the time a model takes to process the prompt and generate the response, without considering input and output tokens per second. What it offers is a general idea of the model's speed, which suits a conversation like this one.

It should not be confused with time to first token (TTFT), which runs from sending the prompt until the first token of the response is generated. For the lead's question, the developer reports baseline latency for the Claude model behind the catalog assistant and leaves the per-second columns out.